**What happens before a model sees an MCP skill's instructions**

Instructions from a Model Context Protocol (MCP) server reach the model only after checks, and they arrive with their server origin. For a skill with a manifest, the host confirms the byte size, digest, and frontmatter of the `SKILL.md` fetched through `resources/read`. Before that fetch, the user approves the skill and manifest if approval is required. Earlier still, the host retains an entry, reused from `skills/list` or obtained with `skills/get`, for the server and URI that the user or model chose. This sequence is the Skills extension's message flow for loading.